**Q: I want a list of our Anthropic API keys that work across all workspaces. We're pinned to `anthropic-version: 2023-06-01`, and far more keys come back with no workspace than I expected. Why?**

On `2023-06-01`, the Admin API sets an API key's `workspace_id` to `null` in two cases: the key is in the Default Workspace, or it is an all-workspaces key. That field can't separate them, so your list includes Default Workspace keys.

API version `2026-10-21` distinguishes the two. It replaces `workspace_id` with `scope` on the API key list, retrieve and update responses. A Default Workspace key has that workspace's real ID in `scope.workspace_id`, while an all-workspaces key has `scope: {"type": "organization"}` and no `workspace_id`. Request the list with `2026-10-21` and keep the keys whose `scope.type` is `organization`.